**Worked example: two students use /case-brief**

The /case-brief skill belongs to the law-student plugin in Anthropic's claude-for-legal GitHub repository. Two hypothetical students show how its instructions to Claude apply.

**A 1L in drill-me mode.** A first-year student names a case that she has not yet read. The skill does not brief unread cases, and drill-me mode, in which the student is questioned and pushed on weak answers, enforces that limit through its holding check: she must state the holding first, in one sentence. She cannot, so the skill has her read the case. When she returns and answers, the work moves to facts, issue, reasoning and rule in turn, with the student writing each part. Because a 1L is still learning to read cases, the skill calls for a fuller brief.

She then asks whether this case will be tested. The skill does not tell students what is on the exam. It advises briefing every case, on the ground that "the exam will surprise you."

**A 3L doing bar prep.** A third-year student preparing for the bar has read a case and supplies its name without the text. For his stage the skill calls for rules only. Since anything Claude contributes here comes from memory, the skill requires an `[UNCERTAIN]` or `[VERIFY]` tag on every line Claude is unsure about. He is also warned to keep the brief out of his outline unless he has checked it against the actual case.